After a user types a follow-up question, Claude can receive a prompt in which no previous assistant turn has its thinking left, not even the latest one. A plain user message at the end of a request starts a new turn (a message with only `tool_result` blocks would not), and a limit of one turn then clears everything earlier. That limit is `keep: {type: "thinking_turns", value: 1}` on `clear_thinking_20251015`, in the Claude API's context editing beta `context-management-2025-06-27`.